A media buyer for a footwear brand is unsure whether advice from an automated agent is worth acting on when real ad money is involved. He asks whether anyone has followed such advice and published the outcome. Anthropic's case study on Triple Whale gives one example. A Triple Whale customer received a recommendation from one of the company's Claude-powered agents to scale specific areas of marketing spend, and followed that recommendation exactly. The customer then had its highest revenue day ever, beating its previous record by $200,000. The $200,000 is the margin over the old record, and the account describes a single customer's result as reported in Anthropic's case study.